**Q: How do I log which model got blocked and which one took over? Claude Fable 5, server-side fallback, Python.**

Look inside `response.content`. With server-side fallback (beta header `server-side-fallback-2026-06-01`, Claude API or Claude Platform on AWS), the Messages API puts a marker block at every switch point:

```json
{"type": "fallback", "from": {"model": "claude-fable-5"}, "to": {"model": "claude-opus-4-8"}}
```

Collect those blocks to list each hop that ran and was blocked:

```python
def fallback_hops(response):
    hops = []
    for b in response.content:
        if getattr(b, "type", None) == "fallback":
            d = b.model_dump() if hasattr(b, "model_dump") else dict(b)
            hops.append((d["from"]["model"], d["to"]["model"]))
    return hops
```

An empty list doesn't prove that Fable 5 answered. A turn routed straight to Opus 4.8 because an earlier turn fell back has no such block, so check `usage.iterations` for that case.